An aquarium trusts two identity providers on the self-hosted Claude Managed Agents server behind its feeding-schedule agents: one for employees and one for volunteers. The two developers on staff want to sign in from their command line, and one of them starts registering an application with each provider.

Only one registration is usable. Terminal login uses the application whose client ID is in `login_client_id`, and only one `auth.issuers` entry can set that field. The developers are employees, so it belongs on the employee entry:

```yaml
auth:
  issuers:
    - name: employees
      issuer_url: https://sso.aquarium.example
      audiences: [feeding-agents]
      roles:
        - group: devs
          role: developer
      login_client_id: agents-terminal
```

`login_scopes` lists the scopes that the login requests. Left out, as here, it defaults to `[openid]`. The field needs `login_client_id`, so it has no place on the volunteer entry.